**Unknown CA on our Claude Enterprise MCP tunnel. Is it an incident, or just clutter to remove?**

You can't tell yet, so check before deciding. When nobody can account for a certificate authority listed under **Certificates** on the tunnel's page, work with an Owner through the "Revoke an unused certificate" procedure. It begins by ruling out the harmless explanation: an old CA that one of your installs still serves.

If that check explains the CA, you have your answer. If the CA remains unexplained afterward, also follow the response for a compromised MCP tunnel. That applies even when the Owner has already revoked the CA; revoking it doesn't replace the compromise response.